The Admin API on Claude Platform, which contains the legacy Usage and Cost API (`/v1/organizations/usage_report/messages` and `/v1/organizations/cost_report`), is unavailable to organizations on the claude.ai Team plan. The restriction concerns the Team plan organization. If the company has a Claude Console organization, it can use the Admin API with that Console organization, including the usage and cost report endpoints.